# How to find who turned on a HIPAA configuration

The Compliance API activity feed can show whether an administrator or Anthropic enabled a HIPAA configuration for an organization.

**1. Request the relevant types.** The `activity_types[]` parameter filters by type and cannot be combined with `exclude_activity_types[]`.

```
GET /v1/compliance/activities?activity_types[]=org_hipaa_claude_code_cowork_restrictions_deferred&activity_types[]=org_hipaa_claude_code_cowork_restrictions_enabled&activity_types[]=org_hipaa_full_configuration_enabled
```

**2. Read every page.** Continue until `has_more` is `false`, because a page can hold fewer than `limit` activities while more remain.

**3. Match each entry to the products it covers.**

- `org_hipaa_claude_code_cowork_restrictions_enabled` means that the HIPAA configuration was applied to Claude Code (local mode) and Cowork (local mode).
- `org_hipaa_full_configuration_enabled` means that the unified HIPAA configuration was enabled. That configuration extends the HIPAA configuration to unified Claude, Claude Code cloud sessions and other cloud features.
- `org_hipaa_claude_code_cowork_restrictions_deferred` reports that nothing was turned on. The configuration for Claude Code (local mode) and Cowork (local mode) was left off for the organization when it launched, and it stays off until it is applied.

**4. Read `reason` on the two enablement types.** Both use the same three values.

```python
WHO = {
    "admin_opt_in": "an administrator of the organization",
    "enabled_by_anthropic": "Anthropic",
    "unspecified": "unspecified",
}

for activity in page["data"]:
    if "reason" in activity:
        print(activity["type"], WHO[activity["reason"]])
```

In this Python snippet, `page` is one parsed JSON response. `"admin_opt_in"` attributes the change to an administrator of the organization, and `"enabled_by_anthropic"` says that Anthropic made it for the organization. The deferred type has no `reason` field, so the loop skips it.